Ingrid reviews code quality for a regional bus operator. The first weekly scan of the whole repository has finished, and she cannot find review comments, patches or anything about the test folders.

A Claude Security scheduled scan in GitHub Actions puts its report in the job summary, so that is where Ingrid should look. It comes with no suggested fixes. If a finding is a hard-coded credential, the summary gives only each finding's place, severity and CWE.

The missing test folders have an explanation as well. The scan can set aside folders with no product code, such as tests, and the report's Coverage section names them. Ingrid can read that section to see what was left out.

She also wants findings tracked as alerts. For that, the plugin's CI guide says to add code scanning.